**Is OpenTelemetry tracing for Claude just a Python and TypeScript thing?**

*Every example I've come across uses those two, and my team writes PHP and Rust.*

It reaches further than that. You can set up OpenTelemetry tracing with the Anthropic SDK in eight languages: Python, TypeScript, C#, Go, Java, PHP, Ruby and Rust. Both of your team's languages are included. Whichever one you use, the first step is the same: install the Anthropic SDK, or upgrade it to the latest version if you already have it. For your two languages, that step looks like this:

```bash
# PHP
composer require "anthropic-ai/sdk" "guzzlehttp/guzzle:^7"

# Rust
cargo add anthropic --features opentelemetry-0_33
```